Users of a note-taking app pick their Claude model from a dropdown. The developer wants the "show what the assistant is doing" toggle enabled only for models that support it.

That toggle corresponds to progress updates on Claude Platform: with `thinking={"type": "adaptive", "display": "updates"}`, a `thinking` block with text is a status note for the user. The pattern of counting silent steps and reminding a quiet agent builds on them. It is in beta under the header `thinking-display-updates-2026-08-18`, and nine models are listed:

- Opus: `claude-opus-5-6` and `claude-opus-5-5`
- Sonnet: `claude-sonnet-5-6` and `claude-sonnet-5-5`
- Fable: `claude-fable-5-2`, `claude-fable-5-1` and `claude-fable-5`
- Mythos: `claude-mythos-5-2` and `claude-mythos-5-1`

The app can keep those IDs in an allowlist. For Claude Sonnet 5.5, cap reminders at two or three, since it can read frequent text after tool results as a prompt injection.